The Assumption Analysis Table is built in Phase 3, Risk Scoring, of the Risk Assessment and Assumption Analysis skill in Anthropic's Bio-Research plugin. Claude helps the user give every assumption two scores. Time to Test is the number of months before the user will know whether the assumption is valid. Risk Level runs from 1 to 5: 1 is very likely (>90% confidence), 2 is likely (70-90%), 3 is uncertain (40-70%), 4 is unlikely (10-40%) and 5 is very unlikely (<10%).